To report a conduct problem in a Model Context Protocol (MCP) meeting, channel or repository, write to mcp-coc@anthropic.com. A report sent there is taken up by the Community Moderators, who act under the Contributor Ladder and bring in Core Maintainers if escalation is required. The rules being enforced are those of the MCP Code of Conduct, which covers all of the project's venues.